A materials coordinator has to help quarantine a suspect lot of gaskets, but the plant's combined workbook has no stock sheet this week. She fears that the report will show nothing in the building and that nobody will go looking.

Claude for Manufacturing's `ncr-writeup` skill is written to prevent that reading. It normally takes on-hand inventory by location from the consolidated dataset, the workbook joined from the plant's systems and exports. When the dataset or its `inventory` tab is missing, the skill asks where the parts are, location by location, or it reads the ERP or an inventory export. Each answer is recorded in the nonconformance report (NCR) as unverified until confirmed. The skill never treats a missing tab as zero on hand.